**Q: How do I keep Code sessions from restarting on their own after the token limit resets? Can IT make that the default?**

In Claude Desktop on 3P (20.10192.0 or later), a session that the token budget stopped can continue when the next window starts. To prevent it, clear **Auto-continue when limits reset** on the card that reports the limit. That choice applies to all of your Code sessions on the device until you select the checkbox again.

An administrator can have the checkbox start out cleared for everyone by setting `autoContinueAtUsageLimit` to `false` in Claude Code managed settings on users' devices:

```json
{
  "autoContinueAtUsageLimit": false
}
```